HTTP 200 signals that the Claude API created a federation rule, and the body describes that rule. Identity comes in `id`, `name` and `description`; the trusted issuer in `issuer_id` and `issuer_name`; the conditions and grant in `match`, `target`, `oauth_scope` and `token_lifetime_seconds`. Workspace enablement appears in `applies_to_all_workspaces`, `workspace_ids` and the legacy `workspace_id`, and `attributes` is included too. History is recorded in `created_at`, `updated_at` and `archived_at`, each with a matching `*_by_actor_id` field. This object, returned by the beta endpoint `POST /v1/organizations/federation_rules`, has `"type": "federation_rule"`.